For a mental-math flashcard app, a developer hand-writes JSON for Claude Opus 5.6. She wants deeper reasoning and a summarized view of it, and her draft puts both settings in one object.

The Messages API keeps them apart. `display` sits inside `thinking`, next to the `adaptive` type. `effort`, which controls thinking depth, sits in a separate top-level object called `output_config`.

```bash
curl https://api.anthropic.com/v1/messages \
  -H "Content-Type: application/json" \
  -H "x-api-key: $ANTHROPIC_API_KEY" \
  -H "anthropic-version: 2026-10-21" \
  -d '{
    "model": "claude-opus-5-6",
    "max_tokens": 16000,
    "thinking": {"type": "adaptive", "display": "summarized"},
    "output_config": {"effort": "high"},
    "messages": [{"role": "user", "content": "What is 27 * 453?"}]
  }'
```

Claude Opus 5.6 defaults to `medium` effort, so `high` raises the depth. Thinking is always on for this model, and either a thinking budget or `{"type": "disabled"}` returns a 400.